**Deciding whether to run a custom tool call in a Managed Agents session**

Not every custom tool call from an agent should be executed. In Claude Managed Agents, where your own code runs custom tools and reports their results, some calls need a confirmation before they run, and others must be left alone entirely: never executed and never answered. The application tells these cases apart by looking at the `agent.custom_tool_use` event. Its `evaluated_permission` is `ask` for a call awaiting confirmation and `deny` for a call that gets neither execution nor a result.